**I open the "Thinking" box on the first `thinking_delta`, and users often see an empty box. What's wrong?** *Streaming from the Claude Messages API. I assumed a delta always brings characters.*

A `thinking_delta` can have an empty `thinking` string, and this happens in two situations. When the thinking display setting is `"omitted"` or `"updates"` (beta), a block that holds reasoning still streams at least one empty `thinking_delta`, followed by its signature. A block that does have text can also start with empty deltas.

The first case is common because `"omitted"` is the default on Claude 4.7 and later models and Claude Mythos Preview. Open the box when the first non-empty `thinking` string arrives, and keep reading a block after an empty delta, because text or the `signature_delta` can follow.